A freight-quoting agent on Claude Opus 5.5 has a `get_rate` tool whose description is swapped when a carrier joins mid-conversation, and a connector that periodically publishes its tools again. The developer is sketching a workaround: add `get_rate_v2` and retire the old name.

Both habits collide with preserved thinking on the Claude API, where each `thinking` block's `signature` records the set of `tools` in force when it was produced. A same-name definition change and a connector that re-lists have no natural append-only form unless the `inline-tools-2026-09-15` beta is used; the platform pages show where it is available. The rename-and-withdraw approach the developer sketched does exist, but it is rarely worth the effort. Without the beta, the usual route is a decision: measure the cost, explicitly set `prefix_mismatch_behavior` to `"error"` or `"drop_block"`, and log `input_transformations` or the 400s.